A DevOps engineer won't run a provisioning script until she knows what it creates and in which order. In Anthropic's road trip planner quickstart for Claude Managed Agents, `setup.sh` runs the `ant` CLI command `ant apply` on four files: the planner in `agents/roadtrip-planner.md`, the reviewer in `agents/plan-reviewer.md`, the environment in `environments/roadtrip-planner.yaml` and the vault in `vaults/roadtrip-planner.yaml`.

Each agent is defined in Markdown, where the frontmatter is the configuration and the prose is the system prompt. Order follows from a dependency. The planner is a coordinator whose roster, its list of agents to delegate to, names the reviewer's file. For that reason, `ant apply` creates the reviewer first and pins the planner to the reviewer's version.